A C++ developer at a fitness-coaching company receives sound from live classes in a callback and wants to save it to disk. He needs two things from each chunk: where the samples are and how many bytes to write.

In the Zoom Video SDK for Windows, each chunk arrives as an `AudioRawData` object. `GetBuffer()` returns a `char*` pointing to the PCM sample buffer, and `GetBufferLen()` returns an `unsigned int` with the buffer size in bytes. The size per callback varies, typically 640-1280 bytes, so the length is read every time. The raw audio capture guide in the Zoom plugin, from Anthropic's knowledge-work-plugins repository, combines the two methods like this, where `m_outputFile` is a file stream opened in binary mode:

```cpp
char* buffer = data->GetBuffer();
unsigned int length = data->GetBufferLen();

if (m_outputFile.is_open() && buffer && length > 0) {
    m_outputFile.write(buffer, length);
}
```